The only snippet a Go developer at a parking-garage operator could find for "show which Anthropic organization I'm connected to" was written in Python. He wondered whether the Go version would need a different approach.

It needs only a different spelling. The Admin API reads organization info in Python with:

```python
org = client.beta.organization.retrieve()
```

In Go, the same operation is `Organization.Get(ctx)` under `client.Beta`. Every common Admin API operation follows the same shape in each SDK language, so a Python example translates by adjusting names. Listing members shows the pattern: `client.beta.organization.users.list(limit=10)` in Python, `client.beta.organization.users.list({ limit: 10 })` in TypeScript, and `client.Beta.Organization.Users.ListAutoPaging(ctx, params)` in Go. TypeScript writes sub-resources in camelCase, such as `apiKeys`. The Admin API is in every SDK release from August 26, 2026 on.